**A note to a new teammate about server-side errors from the Claude API**

Welcome aboard. You asked why our recipe assistant's logs show errors that nobody seems to be fixing in code, so here is how we read them.

Only three Claude API status codes are ones we answer by trying again: 429, 500 and 529. In the response body their types are `rate_limit_error`, `api_error` and `overloaded_error`. Keep one exception in mind. If a 429 comes from our usage tier's monthly spend cap, trying again accomplishes nothing until access resumes.

You will see 500 and 529 side by side, and they have different stories. A 500 Internal Server Error means that Anthropic's service had a temporary issue or that API processing hit a bug. A 529 Overloaded means that demand on the API is high or that service capacity has been reached. Our first move is identical for both: retry with exponential backoff, where each pause is longer than the last.

What we do next is where they part ways. When 500s keep coming after the retries, open status.anthropic.com, which is Anthropic's status page, before you start taking our request code apart. When 529s pile up, consider sending the work to a different model. Haiku is often less loaded, which makes it a natural candidate, although "often" is not a guarantee and the backoff logic should stay in place for it too.

The codes 400, 401, 402, 403, 404 and 413 are not retryable, so bring those to me as things to fix. A handful of 500s or 529s that succeed on a later attempt needs no ticket.